A product engineer wants to move an agent that keeps notes between sessions and uses packaged skills onto a self-hosted sandbox setup. She has picked the `managed-agents/self-hosted-sandboxes/openshell-policy` reference in Anthropic's claude-quickstarts repository, which runs each Claude Managed Agents session's tools in an NVIDIA OpenShell sandbox under a signed ceiling, a file setting the most network access a kind of agent may ever hold.

Her agent will fail there as things stand. The reference's ARCHITECTURE.md lists 18 open points, and the first covers this case: the sandbox image has no writable `/mnt/memory`, and the base policy has no memory or skill routes. Agents that use memory stores or skills need both pieces. Before running hers, she has to add a writable `/mnt/memory` to the image, add the memory and skill routes, and prove those routes.